**GDPR request from an individual: what deadline does the legal plugin's compliance-check skill give?**

Thirty days. According to the `compliance-check` skill in Anthropic's Legal Productivity Plugin, requests made under GDPR (General Data Protection Regulation) data subject rights must be answered within 30 days, and that period is extendable by 60 days for complex requests. The skill lists six kinds of request that the deadline covers: access, rectification, erasure, portability, restriction and objection. Because regulatory requirements change frequently, the skill tells users always to verify current requirements with authoritative sources, and it states that it does not provide legal advice.